The "Add files, connectors, and more /" indicator sits in the bottom-left corner of Claude's message input area. It gives access to the resources and prompts of a remote MCP (Model Context Protocol) server once that server is successfully connected. Click the indicator, hover over "Connectors", then move the cursor over the server's "Add to" entry, for example "Add to Example Remote Server". An attachment menu appears listing all available resources and prompts, and the user selects those to include in the conversation.